Cursor's cloud agents are coding agents that each have an isolated virtual machine (VM) of their own. According to the description of the Code with Claude session given by Alexi Robbins, Head of Engineering for Cursor's async agents, Cursor set them up this way so that the agents can write code, spin up browsers, test their own changes, and deliver merge-ready pull requests (PRs) in parallel.